**Q: What business problem was Bubble trying to fix when it brought AI into its no-code platform?**

A: The problem was losing new users before they saw what Bubble could do. Before AI, visual development languages, which let non-coders build apps without writing code, required a significant time investment to learn. New users often churned, meaning they left, before reaching the moment where things clicked. In Bubble's Claude customer case study, Zachary Tessler, AI Engineering Lead at Bubble, put it this way: "The #1 business challenge we solved was showing value to users faster." The case study frames the challenge as closing the gap between a user's first prompt and first app.